The absence of an error doesn't always show that a Claude Opus 5.6 conversation history is free of edits. In one case, a request whose `system`, `tools`, or earlier messages changed ahead of a resent thinking block fails the prefix check without an error by default, and the API can discard the affected blocks. That case is an item submitted through Message Batches.